The Virtual Agent reference file in the Zoom plugin's rest-api skill, `references/virtual-agent.md`, exists for endpoint discovery and inventory of the Zoom Virtual Agent API. Its notes set it apart from the same skill's `examples/` folder, which it links as `../examples/`. That folder is for orchestration patterns and should not be treated as the canonical source of path names. The Zoom plugin is a partner-built Claude plugin in anthropics/knowledge-work-plugins.